**I assumed a system message is the most trusted way to pass along what a user types mid-task. Isn't it?**

Not on Claude Sonnet 5.5. A mid-conversation system message placed directly after a tool result is one of two placements that make the model likely to mistake a user's words for indirect prompt injection, meaning malicious instructions arriving through content it reads. The other is inside a `tool_result` block. Claude Sonnet 5.5 misreads that placement most often, so never put user text there.

You can recognize the problem by the reply: the model says the tool result contained text posing as a message from the user, then ignores the message or asks for confirmation. Put the user's words in a text block of the user message, after its last `tool_result` block.